**Making sure the advisor's video appears in the main session**

To get remote video showing after a customer moves from a custom waiting room to the main session in a Zoom Video SDK web app, two things happen at main join: participants from `getAllUser()` are rendered immediately, and a short retry/poll window covers late stream availability. The app also responds to `user-updated`, `user-added` and `peer-video-state-change`, with listeners bound a single time and their logic gated by the current session mode. Together these steps form the fix pattern in the Zoom plugin's troubleshooting guide.